The Claude Marketplace partner waitlist is the route by which a company applies to offer a Claude-powered solution on the Claude Marketplace, Anthropic's venue for Claude-powered tools aimed at enterprise customers. A company building such a product registers its interest to join the waitlist. Anthropic's team then follows up with the company to discuss eligibility and next steps.